Claude Cowork brings the agentic capabilities of Claude Code to a visual interface, so a user can hand off complex, multi-step tasks without opening a terminal. With Cowork, Claude can reach local files directly, with no manual uploads, and can work on long-running tasks like research synthesis, file organization, and document generation. It is available on all paid plans (Pro, Max, Ultra, Team, Enterprise) through Claude Desktop on macOS, Windows, and Linux (beta).